**Locating a small toolbar icon in a large screenshot with Claude**

*Is there a zoom trick? The icon I need is a speck once the screenshot gets shrunk.*

Cropping is the trick. Small elements lose coordinate precision when Claude downscales an image, so cut out the region of interest and send only that crop. The coordinates then describe the crop, and you add the crop's origin (its top-left position in the full image) to get back to the screenshot. In Python:

```python
crop_x, crop_y = 1400, 0          # crop origin in the full screenshot
x, y = 212, 35                    # point Claude returned for the crop
full_point = (x + crop_x, y + crop_y)   # (1612, 35)
```

If the crop is big enough to be resized too, rescale before offsetting. Alternatively, use a high-resolution-tier model, which allows 2,576 px edges and 4,784 visual tokens.